**How do I pair the start of a scheduled Managed Agents run with its result in my webhook handler?**

Key on `data.deployment_run_id`. In Claude Managed Agents, `deployment_run.succeeded` and `deployment_run.failed` carry the same `data.deployment_run_id` as the run's `deployment_run.started` event. With the Python SDK, where `event` comes from `client.beta.webhooks.unwrap()` and `runs` is your own dictionary:

```python
data = event.data
if data.type.startswith("deployment_run."):
    runs.setdefault(data.deployment_run_id, set()).add(data.type)
```

A set suits this job because delivery order is not guaranteed, and the result may reach you before the start.

All three events fire only for scheduled runs. Manual runs emit no `deployment_run.*` events, so any run count built from these webhooks leaves manual runs out.